**I'm logged into the Linux server as root. Can I run the bwrap check for Claude Desktop's Code sandbox from here, or just `sudo` into a developer's account?**

Neither. The check must come from a real sign-in as a user who runs Code sessions. Root doesn't count, and neither does switching to that user with `su` or `sudo`. Once signed in as that user, run:

```bash
bwrap --unshare-user --unshare-net --dev-bind / / /bin/true
echo $?
```

If your users' logins map to different SELinux users, a single run isn't enough. Repeat the check once per mapping, using one login from each. Install `socat` only if all of those runs exit with status 0.